**Q: My impression is that Cognition wants Devin to be the one product that handles all of software engineering. Is that how Scott Wu sees it?**

No. Wu, the CEO of Cognition, the company behind the AI software engineer Devin, told Anthropic in a Q&A: "I really don't believe that there's just a single product for all of code or all of software engineering." He described a narrower approach. According to Wu, Cognition has always asked itself which thing it really wants to narrow in on and focus on above all else, and how it will turn that thing into "a true best-in-the-world experience." The thing it picked, he said, is largely the whole flow of working with a full remote agent.